# Troubleshooting: The SDK Returns 401 After a Successful `ant auth login`

**Symptom.** You signed in to the Claude API with Anthropic's `ant` CLI, and `ant` commands work. Code using an Anthropic SDK, however, fails with a 401 or a credential error, or seems to be using an older login.

**What should happen.** `ant auth login` saves an OAuth profile that SDK calls pick up automatically, so a bare `Anthropic()` client ought to work. First rule out a simpler explanation: a script that reads `ANTHROPIC_API_KEY` directly never sees the profile.

**Likely cause.** The CLI and the SDK are looking in different folders. Profiles are kept under `$ANTHROPIC_CONFIG_DIR`, by default `~/.config/anthropic/` on Linux and macOS or `%APPDATA%\Anthropic` on Windows, with `configs/<profile>.json` for settings and `credentials/<profile>.json` for tokens. Two situations split the locations:

- On Linux or macOS, when `XDG_CONFIG_HOME` is set, `ant` uses `$XDG_CONFIG_HOME/anthropic`. The Python, Java, Ruby and PHP SDKs keep reading `~/.config/anthropic/`.
- On Windows, versions of the PHP SDK earlier than 1.11.0 read a folder other than the one `ant` uses.

If the SDK's folder has no profile, the login is missed. If it holds a profile from an earlier sign-in, the SDK finds that one.

**Fix.** Look up the folder that `ant` is using, then point the SDK at it:

```sh
ant auth status
export ANTHROPIC_CONFIG_DIR="<the Config dir value from the output>"
```

The value to copy is labeled `Config dir`. Set the variable in the environment where your application runs.